**`test_db.db` and the `employees` table**

`test_db.db` is the SQLite file that the Claude Cookbook notebook "How to make SQL queries with Claude" uses as its test database. Python's `sqlite3.connect` opens the file, or creates it when it does not exist. The `employees` table has four columns: `id`, `name`, `department` and `salary`. Rows from a list of tuples called `sample_data` are inserted with `executemany` and then committed.

```python
conn = sqlite3.connect("test_db.db")
cursor = conn.cursor()
cursor.execute("""
CREATE TABLE IF NOT EXISTS employees (
    id INTEGER PRIMARY KEY,
    name TEXT,
    department TEXT,
    salary INTEGER
)
""")
sample_data = [
    (1, "John Doe", "Sales", 50000),
    (2, "Jane Smith", "Engineering", 75000),
    (3, "Mike Johnson", "Sales", 60000),
    (4, "Emily Brown", "Engineering", 80000),
    (5, "David Lee", "Marketing", 55000),
]
cursor.executemany("INSERT INTO employees VALUES (?, ?, ?, ?)", sample_data)
conn.commit()
```